Reasoning before acting and a forced tool call are alternatives on Claude Haiku 5.5. An agent that forces a call, whether to any tool or to one specific tool, gets the call at the start of the response with no thinking ahead of it. An agent that wants thinking first describes in its prompt when to use the tool, sends `{"type": "auto"}`, and later returns the `thinking` blocks unchanged alongside the tool results. The Messages API parameter that makes this choice is `tool_choice`, where `any` or a named tool forces the call.